# Troubleshooting: the Claude Plugins page

**Customize is missing from the sidebar.**
It was renamed. On accounts that have the unified Plugins experience, Customize appears as Plugins in the sidebar, the chat menu, and settings.

**The Skills and Connectors tabs are gone.**
One Plugins page replaces the former Skills, Connectors, and Plugins tabs in Claude. Finding, adding, and managing any of the three happens there.

**Plugins stopped working in Claude Cowork or the Code tab of Claude Desktop.**
On a Team or Enterprise plan, check whether Skills are disabled for the organization. From November 30, 2026, a disabled Skills setting blocks plugins in the Claude Desktop app too, because skills become packaged into plugins. The same rule was already in effect for Claude web and Claude Code.

The fix requires an organization owner, who opens Organization settings > Library > Policy, switches on Cloud code execution and file creation if it is off (plugins depend on it), and then switches on Skills. That setting carries the name Plugins as of November 30, 2026. For organizations on the HIPAA configuration, turning it on does not bring plugins, skills, or connectors under the BAA (business associate agreement), and protected health information (PHI) must stay out of them.

**A connector is still connected after its plugin was removed.**
This is expected. When a plugin bundles skills and a connector, removing the plugin does not disconnect the connector. Disconnect the connector as a separate step.